**Annotated request: each parameter of a Claude token-profile query**

The request below asks the Usage and Cost Analytics API where an organization's Claude tokens went. Line breaks are for readability.

```
GET /v1/organizations/analytics/usage
  ?group_by[]=model
  &time_bucket_width=1d
  &starting_at=<a UTC midnight>
  &ending_at=<a later UTC midnight>
  &limit=1000
```

`group_by[]=model` separates the counts by model. Four other dimensions answer different questions: `api_key_id`, `workspace_id`, `service_tier` and `context_window`. A Claude Enterprise organization cannot split by the first three.

`time_bucket_width=1d` breaks the range into daily buckets. Delete this line and the response holds one row per model spanning the whole range.

`starting_at` and `ending_at` both belong on UTC midnights. The API applies date limits, so learn them before choosing a range.

`limit=1000` is the value to send for this profile. Rows are paged, and empty results follow rules of their own, so account for both before drawing a conclusion from a response.

What comes back in each row is a split of the tokens: `uncached_input_tokens`, `cache_read_input_tokens`, `cache_creation.ephemeral_5m_input_tokens`, `cache_creation.ephemeral_1h_input_tokens` and `output_tokens`. Weighing `cache_read_input_tokens` against `uncached_input_tokens` yields the prompt cache hit rate that the traffic actually achieves.

Repeating the request with other groupings costs no tokens, because it reads a report and runs no model. Whenever a credential is available, these real counts are preferred to an estimate made from code.